A bicycle repair chain has an assistant that walks mechanics through gearbox diagnostics. Its developer has drafted a terser prompt and wants to try it in one conversation, without changing what the mechanics in twelve shops see.

Claude Managed Agents (beta) handles this at session creation. A session normally points at a saved agent, but the `agent` parameter also accepts the type `agent_with_overrides`, which replaces chosen fields for that session only. The fields that can be overridden are `model`, `system`, `tools`, `mcp_servers` and `skills`, and only the ones that should differ need listing.

In Python, this is the value of `agent` for `client.beta.sessions.create`:

```python
agent={
    "type": "agent_with_overrides",
    "id": "agent_abc123",
    "system": "Answer mechanics in numbered steps, one line each.",
}
```

`version` is optional in this form, so the example leaves it out. Other sessions that use `agent_abc123` are unaffected by the draft prompt.